The head of IT at a regional credit union asked a contractor to write automation that decides which team tools Claude picks up in the company's Slack channels. Before quoting the job, the contractor wants to know whether the client can use such an interface at all, and how settled it is.

The interface in question is the Claude Tag API on Claude Platform. It includes endpoints for managing the plugins of a Claude Tag Bundle, the object that gives Claude tools in the Slack channels and workspaces it's attached to. Only Claude Enterprise organizations have access, so the contractor first confirms that the credit union is one. The API's status is beta, and plugin management falls under that status too. Its beta header is `experimental-claude-tag-2026-10-21`.